**How to prepare a client update with the legal-clinic `status` skill**

These steps apply to a law school clinic student using the legal-clinic plugin from Anthropic's anthropics/claude-for-legal repository.

1. **Run the client mode** with `/legal-clinic:status client`. The skill pictures the reader as probably stressed and possibly unfamiliar with legal process. It writes at the reading level set by the plain-language standards in the plugin's CLAUDE.md config file, and the default is 6th grade.

2. **Check that the letter answers four questions.** It should say what has happened since the client last heard from the clinic, what happens next and when, what the client needs to do (if anything), and how to reach the clinic.

3. **Read it for plain English.** The skill's own illustration is to write "We filed your answer with the court on [date]" and to avoid "The responsive pleading was submitted."

4. **Confirm the sign-off.** The template closes like this:

```markdown
[Student name]
Law Student, Certified Legal Intern
Under the supervision of [Supervising Attorney]
[Clinic name]
```

   Some jurisdictions require specific forms of law-student sign-off language, so check your jurisdiction's student practice rule.

5. **Pass the gate before sending.** The skill treats sending a client update as a consequential action. The gate is the supervision workflow in the `## Supervision style` section of CLAUDE.md, reinforced by the Part 0 role check, which confirms that a licensed supervising attorney owns the setup. Make sure the draft has been reviewed under the clinic's supervision protocol, whether that is queue, flag or lighter-touch, and strip every internal review label, such as `[AI-ASSISTED DRAFT]` and `[VERIFY]`, from the copy the client will receive.